*Applied and measured* is the tag for a verified preserved-thinking fix on the Claude API. It requires break share (the share of conversations whose thinking blocks were invalidated) and first-break turn from before and after that single change, plus an eval score where an eval exists. The context is models such as Claude Mythos 5.1 and Opus 5.5+, which check replayed thinking against the earlier conversation. A fix that affects model behavior and has no eval is tagged *needs an eval*, with safety fixes as the exception.